**What URL do I hit to tell the Claude API that my self-hosted worker has picked up a job?**

That is the Acknowledge Work endpoint, a beta endpoint of the Claude API for self-hosted sandbox environments:

```
POST /v1/environments/{environment_id}/work/{work_id}/ack
```

It takes two path parameters, both strings. `environment_id` names the environment that the work belongs to, and `work_id` names the work item, the unit of work being acknowledged. The method is POST. Before writing this call yourself, note that the pre-built environment worker in the SDKs and CLI calls this endpoint automatically, so you do not need to invoke it directly.